**Plugin marketplaces with imitation names in Claude Code**

Plugin marketplaces, the catalogs that Claude Code plugins come from, became subject to a naming rule in version 2.1.280 on September 22, 2026. Some marketplace names are reserved, and the release targeted any marketplace whose name imitates one of them. Such a marketplace is refused when someone tries to add it. If one had already been added before the change, it stops loading.